**Can Claude build and tap through our iPhone app from Code in Claude Desktop on 3P, and will our folder and network limits contain it?**

It can, but those limits won't apply. Set `iosSimulatorEnabled` to `true` (it's off by default) to show the **iOS Simulator** pane in Code. Claude gains tools that build iOS apps, launch them in the simulator, and tap and type in them. You need Macs with macOS 15 or later and Xcode.

The simulator tools run outside the sandbox that Claude Desktop turns on, so `allowedEgressHosts`, `allowedWorkspaceFolders`, and `blockReadsOutsideWorkingDirectories` don't restrict them. A build executes the project's own scripts. The simulator uses the Mac's network and can open files in the user's home folder.